**Questions and answers: finding help on Claude's Pro, Max and Ultra plans**

*I am deciding between Claude Pro, Claude Max and Claude Ultra. Where should I look?*

Open the Claude Help Center and go to the collection, meaning the named group of help articles, called "Pro, Max, and Ultra plans". Comparing paid plans is one of the three things that this collection covers.

*Is Ultra a paid Claude plan like Pro and Max?*

Yes. The Claude Help Center groups Ultra with Pro and Max as paid plans, and all three names appear in the title of the collection that they share.

*I want to manage my Claude subscription. Do I need a different collection?*

No. Managing a subscription falls within "Pro, Max, and Ultra plans" as well, alongside plan comparison.

*Where does the Help Center explain usage limits for these plans?*

Understanding usage limits is the third subject of the same collection. A person with a question about limits on Pro, Max or Ultra can start in the same place as someone with a subscription question.

*How do I find articles about one plan in particular?*

Inside "Pro, Max, and Ultra plans" there is a smaller collection for each plan. Pro plan has 3 articles, Max plan has 2 and Ultra plan has 1. A fourth smaller collection, named General, has 10 articles, which brings the total to 16.